Fifteen seconds is the cap for one Seedance 2.0 video segment, so a script whose total speech exceeds 15 seconds cannot fit in a single segment. A user who asks for angle cuts or a progression of framing also needs more than one segment. Both cases are what the `quickdesign` skill, a Claude skill for QuickDesign's command-line media tool in anthropics/claude-plugins-community, calls a multi-segment promo or explainer.